**The `slack_grid_channel` settings level**

`slack_grid_channel` is a settings level under `sources.enabled`, `sources.environment_id` and `sources.guest_policy`, the attributes of `anthropic_beta_claude_tag_slack_channel` that report where a Claude Tag setting comes from. In the Anthropic Terraform provider (public beta), this level contains a read-only nested attribute named `slack`, documented as "Slack's own identifiers for the channel under that other workspace."

```text
sources.enabled.slack_grid_channel.slack
sources.environment_id.slack_grid_channel.slack
sources.guest_policy.slack_grid_channel.slack
```